About 30 minutes is what it now takes to build a monthly dealer business review at Impel, a task that used to cost an account rep 3 to 4 hours of manual assembly. The change came when Claude began producing the draft brief directly from Snowflake and picking out which moments deserve a spotlight. These figures appear in Anthropic's customer story about Impel, which provides vertical AI to automotive dealers and OEMs.